A repo that isn't on your machine, a long task to start now and check later, or several tasks to run in parallel are all cases for a version of Claude Code that requires no local setup. You can reach it from a desktop browser or from the Claude app for iOS and Android. Coding starts at claude.ai/code, the address of Claude Code on the web.